# Worked Example: Decoding Numeric Errors from the Zoom Video SDK for Linux

Suppose an application built on the Zoom Video SDK for Linux logged four bare numbers: 1003, 3009, 4002 and 6003. Each maps to a name in the `ZoomVideoSDKErrors` enum, as listed in the Zoom plugin's Linux API reference (anthropics/knowledge-work-plugins). All names below omit the shared prefix `ZoomVideoSDKErrors_`.

**1003** falls among the authentication errors (1000+) and is `Auth_Wrong_Key_or_Secret`. Just before it is `Auth_Empty_Key_or_Secret` at 1002. The group opens with `Auth_Error` at 1001 and closes with `Auth_DoesNot_Support_SDK` (1004) and `Auth_Disable_SDK` (1005).

**3009** is a session error (3000+) named `Session_Password_Wrong`, next to `Session_Need_Password` at 3008. The group starts with `Session_Join_Failed` (3001), `Session_No_Rights` (3002), `Session_Already_In_Progress` (3003) and `Session_Dont_Support_SessionType` (3004). It continues with `Session_Reconnecting` (3005), `Session_Disconnecting` (3006) and `Session_Not_Started` (3007), and ends with `Session_Remote_DB_Error` (3010) and `Session_Invalid_Param` (3011).

**4002** is `Session_Audio_No_Microphone`, one of four audio and video errors. The other audio code is `Session_Audio_Error` at 4001. On the video side, 5001 is `Session_Video_Error` and 5002 is `Session_Video_Device_Error`.

**6003** is `Session_Share_You_Are_Not_Sharing`, the third of five share errors. Before it come `Session_Share_Error` (6001) and `Session_Share_Module_Not_Ready` (6002). After it come `Session_Share_Type_Is_Not_Support` (6004) and `Session_Share_Internal_Error` (6005).

The `Session_` part of a name does not identify the numeric group, since the audio, video and share codes use it too. The highest listed value, 7001, stands apart as `Dont_Support_Multi_Stream_Video_User`.